A paralegal at a logistics company has an engineer's write-up of a new routing idea on her desk. Before anyone pays for a search, her general counsel wants to know whether the idea is even the kind of thing the US patent system protects.

That question belongs to Screen 3 of `/ip-legal:invention-intake`, a first-pass screening skill in the ip-legal plugin of Anthropic's claude-for-legal repository. Screen 3 covers subject-matter eligibility under § 101 and asks whether the invention is an abstract idea, a law of nature or a natural phenomenon. The skill describes it as the hardest of its screens, the most litigated, and the one most likely to require a specialist read. For that reason, anything borderline is flagged for specialist review. She runs the command with the write-up pasted in, and the screen returns a ✓, 🟡 or 🔴 verdict with one line of reasoning.